An organization whose policy forbids consenting to a third-party app can still deploy Claude for Outlook, with approval held under its own app rather than Anthropic's and no change to the data flow. It first registers a single-tenant Entra app of its own, giving it the delegated Microsoft Graph permissions Mail.ReadWrite, Calendars.Read, People.Read, User.Read and offline_access. Admin consent is then granted on that app. Finally, when the Outlook manifest is generated with the claude-for-msft-365-install plugin, the app's client ID goes in as `graph_client_id`.